# Two Ways to Gather a Month of Xero Data

Anthropic's Small Business plugin includes a month-end-prep skill that needs a profit and loss statement and a transaction register to close a month. For a Xero ledger, the data arrives either through the Xero connector or, when Xero is not connected or not authorised, through exports that the owner provides.

| | Through the connector | Through exports |
|---|---|---|
| Profit and loss | `get_profit_and_loss` for the month | Profit and Loss report for the month |
| Register | `get_bills`, `get_invoices` and `get_bank_account_transactions`, pulled separately | Account Transactions report, all accounts selected, same period |
| Organisation details | `get_organisation_info` (base currency, country) and `get_organisation_financial_year` (year end) | No export is named for these |
| How data gets missed | Stopping at the first page | Collecting only one report |

**Completeness through the connector.** Every read returns a single page of results. The skill tells Claude to request the month in one call per bank account and one call per document type, then to continue paging until the response reports that nothing more remains. A register built from first pages alone must not be called complete.

**Completeness through exports.** Both reports have to be requested, since neither the Profit and Loss report nor the Account Transactions report stands in for the other. The Account Transactions report also leaves out unreconciled bank lines, so their count has to come from the owner or be marked in the close packet as not available.

**A caution on tool names.** The skill's Xero reference took the names in the table from the connector's published surface. It says to confirm each against the connected server before the first live close.